**`thread_unsupported_request`: default and opt-out**

`thread_unsupported_request` is an error that can occur on Claude message threads (beta). The SDK thread helper, which creates and continues threads for you, doesn't recover from it unless told to, so the error surfaces in application code just as `thread_fingerprint_mismatch` does. The opt-out is chosen at creation time: give the helper `unsupported_request_behavior` with the value `continue_unthreaded` (Python spelling). After a `thread_unsupported_request` error, such a helper goes on with the conversation and omits the `thread` parameter.